# Decision Guide: Where the Zoom Plugin Sends Android Meeting SDK Questions

The Zoom plugin, a Claude plugin for Zoom integrations in Anthropic's `knowledge-work-plugins` GitHub repository, keeps a short reference for the Zoom Meeting SDK on Android at `skills/meeting-sdk/references/android.md`. Three situations in that reference come with a specific action.

| Situation | What the reference advises |
|---|---|
| The question is about "Invalid signature" | Use `signature-playbook.md` |
| You need to discover interfaces or check for version drift | Use `../android/references/android-reference-map.md` |
| You are investigating a problem | Collect logs and the specific error code |

The advice on logs comes with a rationale. According to the reference, many issues are version or parameter mismatches, which is why it asks for the logs together with the particular error code. Versions also figure in the second row, since the Android reference map is the file named for version drift checks as well as for interface discovery.

Separately, the reference lists the questions it identifies as common on forums. There are three of them:

- "How do I integrate the SDK with Gradle and resolve dependency conflicts?"
- "How do I implement custom UI (vs default UI)?"
- "How do I get audio/video/raw data access?"

These cover build setup with Gradle, the choice between a custom and the default user interface, and access to audio, video or raw data. The file lists them without answering them in place. Of the two documents in the table, only `signature-playbook.md` is tied to a particular error message.